**Prompt review: four requests for Claude's code execution and file creation**

These prompts were written for the code execution and file creation feature in the Claude apps, available on every plan from Free to Enterprise. Specific requests that describe structure, content and formatting are recommended, and each review applies that test.

```
Create a monthly budget tracker with income, expense categories, and
automatic calculations for savings.
```
This one is ready to send. It lists the parts of the sheet, and Claude responds with an Excel file that has proper formulas, formatting and even charts.

```
Extract all the data from this PDF into an Excel spreadsheet and create a
summary chart.
```
Source, target and visualization are all stated. The request suits a PDF that contains tables or forms: Claude pulls out the data, organizes it as a spreadsheet and adds the chart.

```
Create a quarterly sales report using this CSV data, including trend
analysis and recommendations.
```
Claude analyzes the data and returns a formatted Word document or PDF with charts and insights. Naming the format would remove the ambiguity. For readers in another language, name that too, because generated files support multiple languages with proper formatting and regional standards, as does the user interface.

```
Do machine learning on this.
```
Here the goal is missing. A better version uploads the CSV, states the outcome that the model should predict and asks for a report. Claude then uses Python to train a model on the data and explains its steps, how good the model is and what the results are.

One exception affects all four: after Claude uses linked accounts in Personal Finance in a chat, it may be unable to run code or make Word, Excel, PowerPoint or PDF files there.